**Q: Which regex flavor do hookify patterns use? A few examples would help, since I'm rusty.**

The `pattern` field in a hookify plugin rule uses Python regex syntax. The hookify help lists these building blocks:

- `\s` is whitespace.
- `\.` is a literal dot.
- `|` means OR.
- `+` means one or more.
- `*` means zero or more.
- `\d` is a digit.
- `[abc]` is a character class.

It also gives four worked examples. The pattern `rm\s+-rf` matches "rm -rf", and `console\.log\(` matches "console.log(". To catch either of two calls, `(eval|exec)\(` matches "eval(" or "exec(". Finally, `\.env$` matches files ending in .env.